**Q: Okay, I'm confused. I see both `anthropic-java-vertex` and `anthropic-java-google-cloud`. Is one just the renamed version of the other?**

They aren't old and new names for one thing. Claude is offered on Google Cloud in two ways, and the Anthropic Java SDK has a separate artifact and `Backend` class (the platform-specific piece that you pass to the client) for each:

| Offering | Artifact | Class |
|---|---|---|
| Claude Models on Google Cloud (Google managed) | `com.anthropic:anthropic-java-vertex` | `VertexBackend` |
| Claude Models on Google Cloud (Anthropic managed) | `com.anthropic:anthropic-java-google-cloud` | `GoogleCloudBackend` |

Find out which offering your project uses, then choose the matching row. Keep in mind that `GoogleCloudBackend`, the Anthropic managed one, is in beta.